# Worked example: two lookups succeed and one fails

A Python script uses the Messages API to check whether a job site is ready for fieldwork. Claude's response stops with `stop_reason` set to `tool_use` and holds three `tool_use` blocks, each a tool request with a distinct id: `toolu_01` for `get_project_status`, `toolu_02` for `get_site_weather` and `toolu_03` for `get_permit_state`.

Each call passes through this code. `HANDLERS` is a dict that maps tool names to the Python functions doing the work.

```python
result = {"type": "tool_result", "tool_use_id": call.id}
try:
    result["content"] = HANDLERS[call.name](**call.input)
except Exception as exc:
    result["content"] = f"{call.name} failed: {exc}"
    result["is_error"] = True
```

**The two successes.** The status and permit handlers each return a string. That is valid as it stands, because `tool_result` content may be a string or a list of content blocks.

**The failure.** Suppose the weather handler raises an exception. The `except` branch stores the error text as the content and sets `is_error` to `True`. An error message should tell Claude what went wrong and what to try next, so the handler's exception text includes both.

**The reply.** With illustrative content, the next message is:

```json
{"role": "user", "content": [
  {"type": "tool_result", "tool_use_id": "toolu_01", "content": "Project is active."},
  {"type": "tool_result", "tool_use_id": "toolu_02", "is_error": true,
   "content": "get_site_weather failed: the lookup timed out. Call it again."},
  {"type": "tool_result", "tool_use_id": "toolu_03", "content": "Permit is approved."}
]}
```

The error result shares one user message with the other two. Splitting results over separate user messages would make the history look like one tool request at a time, a common reason Claude makes fewer parallel calls. Claude Academy's demo of this site check ran on Claude Sonnet 5 (`claude-sonnet-5`) in September 2026, and results may differ on newer models.